**Can my script tell "rule doesn't exist" from "rule exists but my token isn't allowed" in Anthropic's federated token exchange?**

Not from the response. In Workload Identity Federation, `POST /v1/oauth/token` returns a single `401 authentication_error` for three situations: the `federation_rule_id` does not exist, the rule is archived, or the JWT you presented is not authorized for it. Covering all three with one error prevents enumeration, meaning a caller can't use the responses to discover which rule IDs are real.

A federation rule is identified by a tagged `fdrl_...` ID. To sort out which case you hit, open the Claude Console, confirm that the ID you send matches the rule, and confirm that the rule has not been archived.